**Eligibility summary for workload authorization grants**

Workload authorization grants (beta) are not eligible for HIPAA, which is true of all Claude Managed Agents sub-features. They are not eligible for zero data retention (ZDR) either, apart from self-hosted Managed Agents under Legacy ZDR. Sessions are stateful resources, and their transcripts persist until you delete them. The endpoints these terms apply to are `/v1/agents`, `/v1/sessions` and `/v1/environments`.